**Preparing slide content for retrieval-augmented generation**

A team that wants slide content in a retrieval-augmented generation (RAG) system can convert each deck to text first. The reason is that embeddings can run into problems when multimodal PDFs, files that combine text with visual elements, are added to them. To produce the text version, the Claude Cookbook relies on Claude's vision capabilities, sending the deck to `claude-sonnet-5-5` through the Claude API.